`messages[n].role == "assistant"` marks an assistant message in a request to the Claude API's OpenAI SDK compatibility layer. Four elements of such a message are fully supported: string `content`, `text` content parts, `tool_calls`, and `function_call`. Three are ignored: content parts of type `refusal`, the `audio` field, and the `refusal` field.